**Checking which sessions Claude can message**

Before asking Claude to message another Claude Code session, you have no preparation to do, since Claude locates the recipient itself. You may still want to look at the reachable sessions, or learn the name by which your other sessions address the current one. That name sits at the top of the listing when the line is shown, and it isn't always shown. The reachable sessions follow beneath it. The command that prints this listing is `/list-agents`.